**`SessionStart` hook for plugin recommendations**

A `SessionStart` hook in Claude Code is a script whose plain-text stdout is added to Claude's context before the first prompt. In a monorepo whose conventions live in plugins, it can recommend the plugin for the current area. The script reads the launch directory from the hook input, looks that directory up in a path-to-plugin map committed to the repository, and prints the recommendation. Claude then relays it in its first reply.